`MAX_TOKEN_CEILING`, a constant you define (8192 here), limits a retry loop for truncated responses in the TypeScript Claude SDK tool runner (beta). When a message stops with `"max_tokens"`, the loop breaks if `runner.params.max_tokens` has reached the ceiling. Otherwise it doubles the budget through `setMessagesParams()`, which flags state as modified, so the truncated message isn't appended and the same turn is sent again.

```typescript
const MAX_TOKEN_CEILING = 8192;

for await (const message of runner) {
  if (message.stop_reason === "max_tokens") {
    const current = runner.params.max_tokens;
    if (current >= MAX_TOKEN_CEILING) {
      break;
    }
    const doubled = Math.min(current * 2, MAX_TOKEN_CEILING);
    runner.setMessagesParams((params) => ({ ...params, max_tokens: doubled }));
  }
}
```